**Every eval case needs a grader**

A prompt alone doesn't make a loadable test case for a Claude Code plugin. One or more graders, the checks that pass or fail Claude's output, must accompany it, and a case directory can hold them as `graders/<name>.md`, one per file. When none is defined, `claude plugin eval` in v2.1.269 and later can't load the case and shows an `invalid case.yaml` error mentioning `graders`.